# Worked example: removing a vault credential on Google Cloud (Anthropic managed)

A developer who uses Claude through Google Cloud (Anthropic managed) wants to delete the credential `vcrd_011CZkZEMt8gZan2iYPQfSkw` from its vault. The Claude API's beta Delete a Credential endpoint does this.

The endpoint has two path parameters, both strings. For `credential_id`, the unique identifier of the credential to delete, she uses the value above and stores it in `CREDENTIAL_ID`. For `vault_id` she needs the identifier of the vault that contains this credential, which she stores in `VAULT_ID`. Her shell also defines `ANTHROPIC_GOOGLE_CLOUD_PROJECT` and `ANTHROPIC_GOOGLE_CLOUD_WORKSPACE_ID`.

She then runs:

```bash
curl https://claude.googleapis.com/v1/projects/$ANTHROPIC_GOOGLE_CLOUD_PROJECT/locations/global/workspaces/$ANTHROPIC_GOOGLE_CLOUD_WORKSPACE_ID/invoke/v1/vaults/$VAULT_ID/credentials/$CREDENTIAL_ID \
    -X DELETE \
    -H 'anthropic-version: 2026-10-21' \
    -H 'anthropic-beta: managed-agents-2026-04-01' \
    -H "Authorization: Bearer $(gcloud auth application-default print-access-token)"
```

The host is `claude.googleapis.com`. The shell first evaluates `gcloud auth application-default print-access-token`, and the resulting access token becomes the bearer token in the `Authorization` header.

The call succeeds with HTTP 200 and this body:

```json
{
  "id": "vcrd_011CZkZEMt8gZan2iYPQfSkw",
  "type": "vault_credential_deleted",
  "vault_credential_id": "vcrd_011CZkZEMt8gZan2iYPQfSkw"
}
```

The credential's ID appears twice, and the two values always match. She records the one under `vault_credential_id`, since `id` is deprecated and `vault_credential_id` is the field to use in its place.